**Porting a Claude API client from Python to Java. `EnforcedSpendLimitReachedError` doesn't resolve. Was it dropped?**

It exists under Java's own name, `com.anthropic.models.EnforcedSpendLimitReachedException`. Every Claude API error code gets a class or constant named after it, with the spelling adapted to each SDK. For `enforced_spend_limit_reached`, the monthly spend cap code, the names are:

- Python: `anthropic.EnforcedSpendLimitReachedError`
- TypeScript: `Anthropic.EnforcedSpendLimitReachedError`
- Ruby: `Anthropic::EnforcedSpendLimitReachedError`
- Java: `com.anthropic.models.EnforcedSpendLimitReachedException`
- PHP: `Anthropic\EnforcedSpendLimitReachedException`
- C#: `Anthropic.Models.AnthropicEnforcedSpendLimitReachedException`
- Go: `anthropic.ErrorCodeEnforcedSpendLimitReached`
- Rust: `ErrorCode::EnforcedSpendLimitReached`

Make sure that you're on the latest SDK version. The Messages API sends this code with a 429, so place its branch ahead of the general 429 branch. Classes for other codes might live in other namespaces.